Tomás maintains a reporting service. He has been typing "please don't write to the database" at the top of every Claude Code session, and he wants a rule that a script enforces instead.

The fit is a `PreToolUse` hook, a handler that Claude Code calls before a tool runs. Claude Code passes it JSON about the event (on stdin, for a command hook), and the handler can return a decision. When his script recognizes a database write, it returns this:

```json
{
  "hookSpecificOutput": {
    "hookEventName": "PreToolUse",
    "permissionDecision": "deny",
    "permissionDecisionReason": "Database writes are not allowed"
  }
}
```

All three fields sit inside `hookSpecificOutput`. `hookEventName` names the event, `permissionDecision` set to `"deny"` refuses the tool call, and `permissionDecisionReason` holds the explanation. This differs from events such as `Stop` or `PostToolUse`, which use a top-level `decision: "block"`.